**Q: A colleague told me that around four in ten organizations let AI coding agents take the lead on development, with people reviewing. That sounded high to me. Is it accurate?**

Your colleague has it right, going by Anthropic's 2026 State of AI Agents Report. The report found that 42% of organizations trusted AI coding agents to lead development, with humans in the loop to review code and set strategy. The share was 47% among enterprises, and 39% among both mid-market companies and startups and small and mid-sized businesses (SMBs). The human role is part of that finding, since the agents lead under human oversight. The report calls the result a meaningful shift in how engineering teams are structured and how code gets written.